**Q: How do I tell whether the ad itself is the problem or something after the click?**

A: The diagnostics reference of the ad-manager skill in Anthropic's Small Business plugin offers two patterns. When frequency (times the average person saw the ad) climbs while CTR (click-through rate) falls, that is creative fatigue: the same people keep seeing the same ad and have stopped noticing it. The fix is new creative, not more money. When CTR is strong but conversion is weak, the ad is doing its job and the landing page or the offer is not. For that second case the reference's instruction is direct: "Do not touch the ad."